**Clicking buttons in my Claude Design prototype does nothing. Broken?**

Likely not. When you edit on the Claude Design canvas, a click selects an element. To run the prototype, press Play, which sits above the artboard (the area holding that screen). The buttons of a clickable artboard respond once it is playing.

If you see no Play button on that artboard, ask Claude in the conversation to make it clickable. You can also state this in your first prompt, for instance by ending a request for a search screen with "Make it clickable." Reviewers who only have "Can view" access are able to use Play on a clickable artboard too.